`INC-2032.md` is an incident thread in Anthropic's oncall-kit GitHub repository, stored in the test-fixture corpus at `test-fixtures/corpus/threads/`. Its heading reads:

```
# INC-2032 — 2026-06-29 (FICTIONAL — test fixture)
```

The thread shows an `mq-stall` alert firing and a responder named Priya Shah finding the root cause, "queue frozen: stale lease after coordinator deploy," then clearing the lease. None of this happened. The incident, the person and the details are made-up sample data and do not record a real event.